**I asked Claude to message an old cloud session by name and it can't find it, though newer ones are listed. Bug?**

That's a known bound in Claude Code's cross-session messaging. When Claude Code fetches the lists of your cloud sessions and your sessions on other machines, it starts with the newest and quits after a limited number of pages. A session old enough to fall beyond those pages isn't picked up, so Claude can't address it by name. Since your newer cloud sessions do appear, your current session is connected to Remote Control, which cloud sessions need in order to be listed, and the session's age is the likely explanation.